# Migration note: taking per-message effort to Amazon Bedrock InvokeModel

A service that already uses per-message effort on the Claude API needs two adjustments before it calls the Amazon Bedrock InvokeModel API (`bedrock-runtime`). Per-message effort is the beta feature in which an empty `system` message carrying `output_config.effort` sets a new effort level for later turns. It is in beta on the Claude API, Amazon Bedrock, Amazon Bedrock (`bedrock-runtime`), Claude Platform on AWS, Claude Models on Google Cloud (Anthropic managed and Google managed), and Microsoft Foundry, but each platform has its own list of supported models.

## Move the beta value into the body

On the Claude API, `mid-conversation-output-config-2026-07-01` travels as a beta header. InvokeModel expects it in the `anthropic_beta` array of the request body instead:

```json
"anthropic_beta": ["mid-conversation-output-config-2026-07-01"]
```

## Recheck the model

| Platform | Models with per-message effort (beta) |
| --- | --- |
| Amazon Bedrock (`bedrock-runtime`) | Claude Fable 5.2, Claude Mythos 5.2, Claude Fable 5.1, Claude Opus 5.6, Claude Opus 5.5, Claude Sonnet 5.6 |
| Amazon Bedrock | Claude Fable 5.1, Claude Mythos 5.1, Claude Opus 5.5 |

Claude Opus 5 supports the feature on the Claude API and appears in neither Bedrock list.

## Update error matching

Code that detects an unsupported model by its error text must handle a second wording. A model without the feature, such as Claude Fable 5, returns a 400 error reading `output_config.effort requires a model that supports per-turn effort; this model does not`. On Amazon Bedrock, those same models and Claude Opus 5 return `Extra inputs are not permitted` instead. A handler that searches only for the first string will miss the failure on Bedrock.